EvenUp, the personal injury legal AI company, has a set of agents whose job is debugging its other agents. Emre Yamangil, EvenUp's Principal Machine Learning Engineer, and his team built them using Claude. Anthropic's customer case study lists these debugging agents as one of two internal projects the team created with Claude; the other was an AI cost-and-forecasting system.